`inline` mode lets you register a SPIFFE issuer's JSON Web Key Set (JWKS) directly with Anthropic's Workload Identity Federation: you export the JWKS and supply it yourself. The alternative is `discovery` mode, in which Anthropic reads an OIDC discovery document from a public HTTPS URL, and that URL must satisfy Anthropic's constraints on URL fields. Either mode gives Anthropic the signing keys for JWT-SVIDs, the signed identity tokens that SPIFFE workloads present for Claude API access.